**Annotating properties on a Claude PHP output model**

*Our booking app gets structured outputs (JSON responses that follow a schema) from Claude through the PHP SDK. The class is written, but I can't see where rules like "party size between 1 and 12" belong. Is there a config array?*

The rules sit on the property itself, in a PHP attribute named `#[Constrained]`. Import `Anthropic\Lib\Attributes\Constrained` and pass each rule as a named argument:

```php
use Anthropic\Lib\Attributes\Constrained;
use Anthropic\Lib\Concerns\StructuredOutputModelTrait;
use Anthropic\Lib\Contracts\StructuredOutputModel;

class Booking implements StructuredOutputModel
{
    use StructuredOutputModelTrait;

    #[Constrained(description: 'Number of guests', minimum: 1, maximum: 12)]
    public int $partySize;
}
```

One attribute can carry several arguments, but they are handled differently. Here `description` goes to the API in the schema. The SDK strips `minimum` and `maximum` from the sent schema, adds them to the description, and checks the response against them.